**There's a leftover `speed: "fast"` in our Claude Opus 4.6 config. Will it break requests, or charge us a premium for nothing?**

Neither. Fast mode was removed for Claude Opus 4.6 on June 29, 2026, and from that date requests to `claude-opus-4-6` with `speed: "fast"` did not return an error. They ran at standard speed and were billed at standard rates, with no premium pricing.

The catch is that a successful response no longer told you that you got fast mode. To see what happened, read the response's `usage.speed` field, which reported the speed used. If the setting is there because you still want fast mode, the route was to migrate to Claude Opus 4.8.